**Q: I think Claude Code can open a screenshot I paste in as a regular file without asking me for permission, even outside the terminal. Am I remembering that right?**

You are. Claude Code 2.1.275 improved the handling of pasted and attached images: they are now saved in a location where Claude can open them as files without a permission prompt. The change covers both ways of adding an image, pasting it and attaching it.

You also have the scope right. The behavior includes Desktop and VS Code, so an image added in either of those is saved the same way.